**`async_mcp_tool` in the Anthropic Python SDK**

`async_mcp_tool(tool, mcp_client)`, imported from `anthropic.lib.tools.mcp`, converts one Model Context Protocol (MCP) tool into a Claude API tool. It is meant for developers who manage their own MCP client connection. The converted tools go to the SDK's tool runner, `client.beta.messages.tool_runner()`, which handles tool execution automatically. Below, `mcp_client` is an initialized MCP `ClientSession`, and the code runs inside an async function.

```python
from anthropic.lib.tools.mcp import async_mcp_tool

client = AsyncAnthropic()

tools_result = await mcp_client.list_tools()
runner = client.beta.messages.tool_runner(
    model="claude-opus-5-6",
    max_tokens=1024,
    messages=[{"role": "user", "content": "What tools do you have available?"}],
    tools=[async_mcp_tool(tool, mcp_client) for tool in tools_result.tools],
)
final_message = await runner.until_done()
```

Awaiting `runner.until_done()` yields the final message.